A biologist keeps her analysis scripts in one folder and a reference table in another. She wants her coding assistant to look at that one table, but she would like to be consulted again before it opens anything else outside the project.

Claude Code 2.1.284 added an answer for this case. In auto mode, one of Claude Code's permission modes, a prompt appears before a read outside the working directories. That prompt gained the choice "Yes, but ask again next time".

Picking it allows the single read in question, and she is still asked about later ones. When Claude Code asks to read the reference table, she chooses "Yes, but ask again next time". The table is read, and the next read outside her working directories brings up the prompt again.